**Event types allowed in a session's `initial_events`**

`initial_events`, the CreateSession field in Claude Managed Agents (beta) that sends events when a session is created, accepts exactly two event types: `user.message` and `user.define_outcome`. It does not accept `system.message`, nor any of the tool-result kinds such as `user.custom_tool_result`. An outcome event describes a goal and requires a `rubric`:

```json
{
  "initial_events": [
    {
      "type": "user.define_outcome",
      "description": "Build a DCF model for Costco in .xlsx",
      "rubric": { "type": "file", "file_id": "file_01..." },
      "max_iterations": 5
    }
  ]
}
```